**My service sizes its requests from constants like `MAX_OUTPUT = 128000` that I typed in myself. Can it ask Claude Platform for the Haiku 5.5 values at startup?**

It can, through the Models API. That is the API for querying a model's limits and capabilities programmatically, and it covers Claude Haiku 5.5 (`claude-haiku-5-5`). Your service can look the values up from code and drop the hand-typed constants.

As a reference point while you make the change, the published figures for Claude Haiku 5.5 are a 1M-token context window and a maximum output of 128K tokens on the synchronous Messages API. The Message Batches API allows up to 300k output tokens for this model with the `output-300k-2026-03-24` beta header.